Two remote tool servers feed a film festival's schedule bot: one for screenings and one for venues. The developer lists both servers but adds a tool entry for only the first, and the Claude API rejects the request.

The beta MCP connector, which lets Claude call tools on remote MCP servers from the Messages API, needs two parameters that agree. `mcp_servers` defines the connections. `tools` must contain an `mcp_toolset` entry whose `mcp_server_name` equals a server's `name`. Exactly one toolset must reference each listed server, and a missing `mcp_toolset` entry is a validation error. The corrected Python call has one toolset per server:

```python
client.beta.messages.create(
    model="claude-opus-5-6", max_tokens=1024,
    betas=["mcp-client-2025-11-20"],
    mcp_servers=[
        {"type": "url", "url": "https://example/screenings", "name": "screenings"},
        {"type": "url", "url": "https://example/venues", "name": "venues"},
    ],
    tools=[
        {"type": "mcp_toolset", "mcp_server_name": "screenings"},
        {"type": "mcp_toolset", "mcp_server_name": "venues"},
    ],
    messages=[{"role": "user", "content": "Where is tonight's premiere?"}],
)
```